An Agent Skills skill directory has one required file, `SKILL.md`, which holds the skill's metadata and instructions. Beyond that file, the directory may contain any files and directories the author wants. Three subdirectory names are suggested for common kinds of content: `scripts/` for executable code, `references/` for documentation, and `assets/` for templates and resources. All three are optional recommendations.

```
skill-name/
├── SKILL.md          # Required: metadata + instructions
├── scripts/          # Optional: executable code
├── references/       # Optional: documentation
├── assets/           # Optional: templates, resources
└── ...               # Any additional files or directories
```